**With the SonarQube plugin, do I have to remember to kick off a scan each time Claude changes a file?**

Not if Agentic Analysis is enabled. In that case, the SonarQube plugin from SonarSource uses PostToolUse hooks to run SonarQube analysis after every file edit, and no manual invocation is required. The purpose is timing: issues are caught the moment they are introduced, instead of surfacing later after a CI pipeline runs or a pull request is opened.

The automatic checking depends on your setup. Agentic Analysis requires SonarQube Cloud, and those features must be enabled in your organization's admin settings. Verification after each edit is described only for the case where Agentic Analysis is turned on.